`claude-mythos-5-2` and `claude-fable-5-2` sit on the same list of supported models, together with `claude-mythos-5-1`, `claude-fable-5-1`, `claude-mythos-5` and `claude-fable-5`. Those six are its Claude Mythos and Claude Fable entries. The list describes Anthropic's workflow for finding results with the stop reason `refusal` and resending them to another model, known as retrying refused batch requests.